Kostiantyn Vlasenko, founder of the stress management app Respiro, considered vision capabilities to be Claude's most under-appreciated feature, according to Anthropic's May 1, 2026 profile. His method was to send Claude a screenshot to analyze and then have it guide him through a complex interface. As an example, he described getting lost in Meta's interface while creating an API token and relying on Claude to show him where to go.